The agents-md mod in Claude Code makes seven kinds of call on `$`, the first argument its hook functions receive: `fs.ancestors`, `session.root`, `session.cwd`, `env.get`, `ui.log`, `telemetry.log` and `telemetry.mark`. On a thin client, whose workspace files are remote, `fs.ancestors` finds nothing, just as the engine's own walk finds nothing. Through `env.get` the mod reads `HOME` and `USERPROFILE` once per load, so that a `~/` path the model hands to a Read resolves where the Read tool reads it.